**Q: My checkout flow can't continue unless the shipping calculator tool runs on this turn. How do I demand that from Claude Fable 5.2?**

Append a mid-conversation system message, which is a message with `role: "system"`, after the latest `user` turn. In it, name the shipping tool, state that the call is required for this turn, and tell Claude to open its response with it. Leave `tool_choice` at `{type: "auto"}`, because forced values return a 400 error on Claude Fable 5.2.

The `user` turn is the normal home for a tool instruction. The system message replaces it when your application requires the call. Earlier turns stay unchanged, so their prompt cache hits and thinking blocks remain valid. Confirm that your platform supports mid-conversation system messages first.